After someone bundled sample recordings into a podcast network's show-notes add-on for Claude, the package grew to 260 MB and the upload started failing. A colleague's tiny package fails too, with another status code, and the developer wants to tell the two problems apart.

The Plugins API for Claude Enterprise uses separate statuses on `POST /v1/organizations/plugins`. A request body over 200 MB is rejected with `413`, so the 260 MB package must shrink to within that limit before it is sent. An upload that breaks the API's upload requirements is rejected with `400`, and the fix is in the plugin's content.

A `400` has one more possible cause on this endpoint: the target marketplace is synchronized from Git or already holds 1,000 plugins. In that case the remedy is another `manual` marketplace, or a change to the repository.